A game studio's producer skims a publisher's confidentiality agreement and spots a sentence handing over rights to ideas shared in meetings, plus a penalty for any slip.

The `triage-nda` skill in Anthropic's legal plugin treats both as grounds for RED, its rating for an NDA (non-disclosure agreement) with significant issues. One trigger is enough. Claude is told to look for, among others:

- An overbroad definition that could capture public information or independently developed materials.
- A broad residuals clause that effectively creates a license to use confidential information.
- An IP assignment or license grant hidden in the NDA.
- Liquidated damages or penalty provisions.
- Audit rights without reasonable scope or notice requirements.
- A highly unfavorable jurisdiction with mandatory arbitration.

A RED agreement should not be signed and requires full legal review. The skill does not provide legal advice.